The collector that Sofia inherited at a furniture retailer accepts traces at `/ingest/spans` and not at the usual `/v1/traces`. She was about to build a small rewriting proxy so that Claude spans would land on the right path.

The proxy isn't needed. A Claude API telemetry destination, registered through the beta endpoint `POST /v1/organizations/telemetry_destinations`, has a `traces.endpoint_url` setting for the full traces URL. The API posts to it exactly as given and appends nothing.

```json
{
  "endpoint_url": "https://gateway.example.com",
  "workspaces": {"type": "all"},
  "traces": {
    "endpoint_url": "https://gateway.example.com/ingest/spans"
  }
}
```

The rules of the base `endpoint_url` still apply, such as `https`, a hostname, no query string and at most 2,048 characters, except that any path is allowed. The scheme, host and port must be the same as in `endpoint_url`, so Sofia can't point traces at a different server this way.